**Can I give Claude a screenshot of a bug or a PDF in the desktop Code tab? On WSL I only see an option for images.**

Yes, Claude Desktop's Code tab accepts images, PDFs, and other files as attachments. Use the **+** button beside the prompt box, or drag files and drop them straight into the prompt. Bug screenshots, design mockups, and reference documents are typical things to share this way.

What you're seeing on WSL is a known limit. If the **+** menu in a WSL session offers **Add image** where you'd otherwise find **Add files or photos**, images are the only thing you can attach. For any other file in the session's folder, such as your PDF, @mention it: type `@` followed by its filename.